`tracer.start_as_current_span` opens one of your own OpenTelemetry spans in Python. With SDK tracing set up, an Anthropic SDK call made inside it produces an SDK span under yours and a Claude API span under that. Send all of them to the same observability platform so it can show one trace. This example messages an existing Managed Agents `session`:

```python
from opentelemetry import trace

tracer = trace.get_tracer("my-service")

with tracer.start_as_current_span("summarize_issues"):
    client.beta.sessions.events.send(
        session.id,
        events=[
            {
                "type": "user.message",
                "content": [{"type": "text", "text": "Summarize the open issues"}],
            },
        ],
    )
```